An economist working on a fixed-point argument launches a long multi-agent proof attempt from her project folder and afterwards cannot remember where its files went. Next time she would like them somewhere of her choosing.

The `/math-proof:siege` skill of the math-proof plugin for Claude Code keeps what it writes in a run directory, called DIR. By default DIR is `./math-proof-run` under the current directory, so her files are in that subfolder of the project folder where she started. To pick another location she sets DIR at the start of the message, quoting the path if it contains spaces:

```
/math-proof:siege DIR=<run-directory> <problem statement>
```

Whether DIR is the default or a path she supplies, the skill has Claude use its absolute path throughout the run's steps.